The backend of a recipe-import app is written in Rust. It asks `claude-opus-5-6` to turn pasted cooking text into JSON matching a schema kept in a file. The developer has written his own cleanup function that walks the schema and deletes constraints the Claude API rejects, which also throws away the guidance they carried.

He is using structured outputs, a stable feature that makes Claude's response follow a JSON schema sent in `output_config.format`. Unsupported schema features return a 400 error there. The Claude SDKs come with structured outputs helpers that transform schemas, and one of them fits this job. In the Rust SDK, passing the schema through `anthropic::json_schema::transform()` before sending it moves constraints the API doesn't support into field descriptions.

If a teammate later adds a service in another language, the SDK helpers also have options for Java, PHP, and Ruby.